Pods in a Kubernetes cluster closed off from the public internet can receive JWTs whose `iss` claim names an internal host. They can still authenticate to the Claude API through Workload Identity Federation. Upload the cluster's public key set to the federation issuer so Anthropic has nothing to fetch, and enter the internal address as `issuer_url`, which is only compared as a string in this mode. `explicit_url` mode handles `issuer_url` in that same way. The JWKS source value for uploading keys is `inline`.